**Can I put a hard dollar limit on a single Claude Managed Agents session?**

Yes. Managed Agents offers an optional session budget, a hard spend ceiling that you set when you create the session. While the session works, the platform continuously prices everything it consumes at public list rates. That running total is called the session's list cost. Once the list cost reaches your cap, the platform stops issuing new model requests for the session. The platform itself enforces the limit, which separates it from `task_budget` on the Messages API: that is an advisory, token-denominated budget that the model uses to pace itself within one agentic loop.